**Debugging slow Claude requests before the hosting decision is made**

*Hi all! Our prototype just sends ordinary message requests to Claude, nothing agentic, and some are slow. I'd love traces. Management hasn't decided where we'll host, though. Could their choice take tracing away from me?*

Not if they pick one of the seven supported platforms. Those ordinary requests go through the Messages API, and it can be traced with OpenTelemetry, a vendor-neutral standard that most observability platforms support, on any Claude model on each of these:

- Claude API
- Amazon Bedrock
- Amazon Bedrock (bedrock-runtime)
- Claude Platform on AWS
- Claude Models on Google Cloud (Anthropic managed)
- Claude Models on Google Cloud (Google managed)
- Microsoft Foundry

The hosting choice would matter if you later adopted Managed Agents, because only three of these platforms list tracing for it.